**Q: One analytics agent for the whole company, or many narrow ones?**

Anthropic's data team says that choice is determined by the company's comfort around access controls and internal data privacy. In its June 2026 article on self-service analytics with Claude, the team describes a tension between two things. Agents are often significantly more performant the more context they have. Broad data access, however, cuts against most companies' governance posture. Where a company lands between those two determines whether it is building one agent or many scoped ones. The team lists this as one of five questions to align on with the organization, because the answers affect the overall approach.